**What is Northwind Media Network, and why does its ad policy appear in Anthropic's cookbooks?**

Northwind Media Network is a made-up company. Its "Ad Creative Acceptance Policy" is a sample document in Anthropic's claude-cookbooks GitHub repository, stored at `capabilities/content_moderation/data/ad_creatives/policies.md`. The file is example data for the cookbook "Content policy enforcement with Claude", which turns a written content policy into rules a program can enforce. Content moderation, as that cookbook describes it, means checking content against a written policy before it goes out and then deciding whether to publish it, reject it, or send it to a human reviewer. The Northwind policy gives the example something concrete to enforce: a set of clauses about which ad creatives are accepted, rejected, or flagged for review.